**The 10-minute check in the Claude SDKs**

The Claude SDKs can refuse a request that could run longer than 10 minutes without streaming. A large `max_tokens` value is what typically brings on this refusal, and the threshold is specified separately for each SDK. The solution is to stream the request. Code that wants one complete response can still have it by collecting the final message with the SDK's helper.